The `data` array is the part of a gateway's `/v1/models` response that Claude Code reads during model discovery, which adds gateway models to the `/model` picker. From each entry it takes `id`, the optional `display_name` and the optional `description`:

```json
{
  "data": [
    {
      "id": "claude-sonnet-4-6",
      "display_name": "Claude Sonnet 4.6",
      "description": "Default model for everyday coding tasks"
    },
    { "id": "claude-opus-4-8" }
  ]
}
```

The first entry uses all three fields, and the second provides only an `id`.